**Allowed domain entries and missing tokens in Claude Tag**

An allowed domain entry in Claude Tag lets requests through to a host but attaches no credential. If an entry also covers the host of a federated connection, including through a wildcard or a `*` entry, Agent Proxy, which adds credentials to Claude's requests, can use the entry in place of the connection. Your gateway or API then receives requests with no token, or AWS or Google Cloud refuses them for lacking valid credentials. Other kinds of request to that host can keep working, for example `POST` while `GET` fails.